**Q: What's the bare minimum my AnnData file has to contain for scvi-tools?**

Three things, going by the scvi-tools data preparation reference in Anthropic's Bio-Research plugin. First come raw integer counts, which can sit either in `adata.X` or in `adata.layers["counts"]`, and a sparse matrix is OK for them. Second is `adata.obs`, a DataFrame of cell metadata. Third is `adata.var`, a DataFrame of gene metadata. "Raw" means not normalized, and the reference stores a copy of the counts before any normalization takes place:

```python
adata.layers["counts"] = adata.X.copy()
```

When the counts are kept in that layer, the reference passes `layer="counts"` to `setup_anndata()` so the model uses them.